**Two columns worth reading slowly: "Thinking" and "Default effort"**

Specification tables for Claude models carry two columns that work together. The first names the thinking mode, and the second gives the starting value of the effort parameter.

Two thinking modes exist. Extended thinking belongs to earlier Claude models and is manual: the developer sets `budget_tokens`. Adaptive thinking hands the choice of how much to think to the model, and the developer influences that choice through effort. Claude Mythos 5.1, Claude Fable 5.2, Claude Opus 5.6, Claude Sonnet 5.6 and Claude Haiku 5.5 all use the adaptive mode.

"Default effort" means the value that the effort parameter takes by default on the Claude API. An empty cell carries information too: a model shown without a value does not support the parameter at all.

| Model | Thinking | Default effort |
| :-- | :-- | :-- |
| Claude Mythos 5.1 | Adaptive (always on) | `high` |
| Claude Opus 5.6 | Adaptive (always on) | `medium` |
| Claude Sonnet 5.6 | Adaptive (always on) | `medium` |
| Claude Haiku 5.5 | Adaptive | `medium` |

Claude Mythos 5.1, which only organizations verified by Anthropic can use, keeps adaptive thinking on at all times and starts at `high`. Claude Haiku 5.5 is the exception in the middle column, since its entry omits "always on".

All four models have a 1M-token context window and 128K maximum output, so the other differences lie in price and knowledge. Per million input / output tokens, Claude Mythos 5.1 costs $10 / $50, Claude Opus 5.6 costs $4 / $20, Claude Sonnet 5.6 costs $2 / $10, and Claude Haiku 5.5 starts from $0.10 / $0.50. The reliable knowledge cutoff is October 2026 for Claude Opus 5.6 and Claude Sonnet 5.6, and June 2026 for the other two.